Having inherited a karaoke-playlist bot from a departed colleague, a developer finds `wrkspc_01JwQvzr7rXLA5AGx3HKfFUJ` in its logs, copied from the `anthropic-workspace-id` header of Claude API responses. He wants a script to tell him which keys point there and whether it is simply the area that came with the account.

The Admin API on Claude Platform answers both questions.

For the keys, compare the ID with the `scope` field of the organization's Developer API keys. That field carries the ID of the workspace a key is scoped to, and this holds for the default workspace too.

For the second question, pass the ID to Get Workspace with an Admin API key. The default workspace, which every organization has, comes back with `"name": "Default"`.

The bot's own key may not be usable for these calls, since keys scoped to a single workspace don't work with the Admin API.